**Need more than 128K output tokens in one response. Possible on Claude Fable 5?**

The 128K figure is the synchronous Messages API limit, and the longer-output option doesn't list Claude Fable 5. That option is in beta and works on the Message Batches API: sending the beta header `output-300k-2026-03-24` raises the ceiling to 300k output tokens.

These models support it:

- Claude Opus 5.5, Claude Opus 5, Claude Opus 4.8, Claude Opus 4.7 and Claude Opus 4.6
- Claude Sonnet 5.5, Claude Sonnet 5 and Claude Sonnet 4.6
- Claude Haiku 5.5

To get up to 300k tokens, pick one of those nine models, submit the job through the Message Batches API, and include the header. On Claude Fable 5, plan around 128K.